**I want Claude to test my iPhone app from the Claude Desktop Code tab. I guess that means turning on computer use so it can take over my screen?**

You don't need to. When the task is running or testing an iOS app, Claude Desktop opens a dedicated iOS Simulator pane, where you can watch Claude run and test the app. That pane doesn't rely on screen control, and it works even if you never enable computer use. Computer use is the broader feature that lets Claude open apps and control your actual desktop, and Claude turns to it only when no more precise tool, such as the iOS Simulator pane, covers the job.